**Q: I ran my Claude API eval once per prompt, and prompt B scored a bit higher than prompt A. Can I call B the winner?**

Not from one run each. A single rep (one trial) is a point estimate with no error bar, so you don't yet know how far the score moves when you simply run the same prompt again. Any difference smaller than that run-to-run spread is not meaningful.

Your runner must support multiple reps, and the numbers you report must carry intervals. Run both prompts several times, look at how much each one varies across its own trials, and compare the gap between A and B with that spread. If the gap is smaller than the spread, the eval hasn't shown that B is better.